Building AI applications, automating workflows and answering questions from data are the three uses that the Claude Marketplace names for one of its listed data and AI platforms. The people doing that work, the listing says, are developers, analysts and business teams. The platform is Snowflake, which the Claude Marketplace tags as "AI Data Cloud" and presents as a product powered by Claude.